Short molecular dynamics is optional and good only for raising red flags when judging designed binders: the authors of Anthropic's gauntlet for such binders say they know of no published evidence that it lifts hit rates beyond independent re-prediction filters of the A1 type. What gets reported is how well interface contacts persist and how widely pose RMSD spreads over seeds and predictors. Alongside come buried SASA (solvent-accessible surface area), shape complementarity, H-bonds and salt bridges, buried unsatisfied polar atoms and interface hydrophobic fraction, marked uncalibrated without Rosetta/FoldX. The binder-gauntlet skill numbers these checks A10 and A11.